**Q: How does the class period actually flow in a history lesson made with Anthropic's `k12-lesson-plan-creation` skill? I worry about getting a long lecture script.**

The lesson sequence runs through four phases in order: background knowledge, source work, discussion and exit ticket, with minutes summing exactly to the period. A long script is ruled out. The background phase carries its content inline as short labeled chunks the teacher actually says, a half page at most and never an essay. Source work uses 2–3 guided analysis questions that build in steps. Students first observe, then source or contextualize, then corroborate and connect to the supporting question, which is the narrower question this one lesson investigates.